The Claude Academy course "AI Capabilities and Limitations" builds its core around four topic sections, in this order: Next Token Prediction, Knowledge, Working Memory and Steerability. Every one of these sections holds two lessons. The first carries the name of the topic, and the second is a "Try It Out" lesson on the same subject. The Knowledge section, for example, contains "Knowledge" followed by "Try It Out: Knowledge".